Some rows on a seller's pasted list may already exist in Common Room, and those known records retain their scores, owner, segments and signals. To tell them apart from new rows, Claude is directed to check every row, using the email for a contact and the domain for an organization. The check is step two of List Mode in the prospect skill of the Common Room plugin, and the tool it calls for is `commonroom_list_objects`.